The File checks beta, added to Inference hooks on December 4, 2026 for Claude Enterprise organizations, put an allow-or-deny step in front of uploads on claude.ai. The verdict came from the organization's own AI security server, and it was given before the file was stored. Coverage was partial: the check applied to some of the files that members uploaded, not to every one.